**Keeping the beta Files API shapes after upgrading**

An application may upgrade its Claude SDK and find that beta Files calls now return what `client.files` returns. The beta shapes still come back for any request that carries the `files-api-2025-04-14` header. The SDK simply quit adding that header itself on August 27, 2026, in C# 12.44.0, Ruby 1.67.0, Java 2.59.0, Go 1.68.0, TypeScript 0.122.0, and Python 1.2.0. The client affected by this change is `client.beta.files`.